The Code Modernization Playbook by Anthropic cites a Deloitte study, which it calls recent, as evidence for the financial impact of modernizing code. As the playbook reports it, the study suggests that companies embracing digital transformation initiatives like code modernization have a 14% higher market value than those that don't. The figure concerns digital transformation initiatives in general, with code modernization offered as one example.